**What goes into the "moat narrative" from Anthropic's Founder's Playbook?**

It's a one-page document that the Scale stage chapter of "The Founder's Playbook: Building an AI-Native Startup" recommends drafting with Claude's help, and its purpose is to inform product marketing. A moat is the advantage that keeps competitors from copying you successfully.

The page tells a three-part story: how your data flywheel works, how long it has been spinning, and why a well-resourced competitor starting today couldn't replicate it in under two years. The flywheel is the cycle in which each improvement makes the product more useful, which drives more usage, which creates more feedback, which in turn drives further improvement.